Sending one user turn to Claude and getting a message back in PHP relies on the language's named arguments. The Anthropic PHP SDK example here labels three of them: `model` (set to `claude-opus-5-6` for Claude Opus 5.6), the camelCase `maxTokens`, and a `messages` array. They are handed to `$client->messages->create`:

```php
use Anthropic\Client;

$client = new Client();

$message = $client->messages->create(
    model: 'claude-opus-5-6',
    maxTokens: 16000,
    messages: [
        ['role' => 'user', 'content' => 'Which planet is closest to the Sun?'],
    ],
);
```